**Q: I'm just starting out as a programmer. How does Anthropic say the engineer's job is changing, and how big a change does it think this is?**

Anthropic called it one of the most significant changes to the software development lifecycle since the graphical user interface. That description appeared in its January 21, 2026 article, "Eight trends defining how software gets built in 2026." The change it described is a shift in what engineers do: they are moving from writing code themselves to coordinating AI agents that write code. Their own expertise is going toward three things, namely architecture, system design and strategic decisions. Anthropic added that this transformation relies on active collaboration between developers and AI.